Ending a member's Claude sessions does not by itself keep a thief out of a Claude Enterprise account. A missing tablet may still carry a live session with the organization's identity provider, and it may reach the member's mailbox. Either one lets the holder sign in to Claude again. The administrator therefore acts at the identity provider first, choosing between signing the person out and disabling the account. Only afterward comes the Claude side, through the Admin API's beta sign-out request or the **Sign out everywhere** action in claude.ai organization settings.